**Status tags on Claude API latency changes**

A status tag states how much evidence stands behind one latency change to a Claude API application. Every change carries one of three. *Measured* is reserved for a change that was timed and also checked on the eval, the project's own test of answer quality. *Quality not checked* marks a change that was timed at most, so nothing is known yet about its effect on answers. *Proposed* marks a change that remains a proposal. In a project with no eval, no change can earn *measured*.